**Our config file hardcodes numbers like "1M context, 128K output" for `claude-sonnet-5-6`, and someone has to update them by hand for every model we add. Can a program look this sort of thing up instead?**

It can. The Models API on Claude Platform lets you query a model's limits and capabilities from code. Its reference is at https://platform.claude.com/docs/en/api/models/list, and that page is where to confirm the request format and exactly which values come back.

The figures you have now are correct for Claude Sonnet 5.6: a 1M-token context window and a max output of 128K tokens on the synchronous Messages API. For a service that supports several models, asking the Models API is the programmatic alternative to copying such values from each model's specification table.